Thousands of customer survey comments wait in a queue to be tagged by Claude. The C# worker that processes them keeps its own counter of calls and pauses at a guessed threshold, which the developer doesn't trust.

The Claude API reports rate limit information in response headers named `anthropic-ratelimit-*`, so the worker can read a figure from the response itself. One of these headers is `anthropic-ratelimit-requests-remaining`. In the Anthropic C# SDK, headers are reached by putting `WithRawResponse` after the client, which returns the HTTP response, and then calling `TryGetHeaderValues` with the header name.

```csharp
using var response = await client.WithRawResponse.Messages.Create(new MessageCreateParams
{
    Model = "claude-opus-5-6",
    MaxTokens = 1024,
    Messages = [new UserMessageParam { Content = "Tag this comment: Delivery was late." }],
});

if (response.TryGetHeaderValues("anthropic-ratelimit-requests-remaining", out var values))
{
    Console.WriteLine(string.Join(", ", values));
}
```

The tagged result itself comes from `await response.Deserialize()`, which returns the normal `Message`.